**Unknown actions and the `mdm_cowork_required_organization` control**

Only five `action` values take part when stored Compliance API attestation activities are compared with Security posture endpoint results: `attested`, `changed`, `renewed`, `cleared`, and `lapsed`. Any other value excludes the activity entirely and earns a single review the first time that value appears. This is set-aside rule S1. Separately, activities for the `mdm_chat_required_organization` control include those naming `mdm_cowork_required_organization`, a treatment set by rule S2.